**Q: How many approval points does rfq-to-quote have, and where?**

The `rfq-to-quote` skill in Anthropic's Claude for Manufacturing plugin has four approval gates, all held by the estimator.

| Gate | Step | What the estimator does |
|---|---|---|
| 1 | 4 | Sends the questions, so no mail leaves on anyone's behalf |
| 2 | 5 | Confirms bid/no-bid |
| 3 | 8 | Confirms the design, so hours derive from what was confirmed and not from what was generated |
| 4 | 11 | Releases the quote |

Under the skill's rules, nothing reaches a customer without human release, and the estimating model it generates never reaches a customer at all.